**Q: I set the thinking budget on Claude Opus 4.5 assuming it was a strict ceiling on reasoning tokens. Can I count on the model stopping right at that number?**

No. In extended thinking, the Claude API mode with thinking type `"enabled"`, the value you give `budget_tokens` is not enforced once the budget is used up. Actual thinking can fall short of the number or go over it, on Claude Opus 4.5 as on the other models that support extended thinking. The hard limit is `max_tokens`. If you set a budget of 4,000, expect usage that may land on either side of 4,000, and rely on `max_tokens` wherever your application needs a limit that is actually enforced.